**Active in the Cyber Verification Program with no active tier**

All tiers `inactive` next to an overall `active` status is a valid combination on a Claude API user profile (beta `BetaUserProfile`). It describes an entity whose only entitlement is the Cyber Verification Program's access to earlier models, which does not count as a tier. On a response that leaves tiers unreported, such a profile shows `active` beside `tiers` `{}`. The other route to `active` is one or more tiers being `active`. The field is `programs.cyber.status`, absent along with `programs` under `user-profiles-2026-09-04` and earlier beta headers.